An auction house runs a Bash loop in which Claude drafts lot descriptions and can ask for a catalog lookup along the way. The developer needs two things after each call: numbers for a usage spreadsheet, and a value that tells the loop why Claude stopped.

Both come in the Claude Messages API response. With the non-streaming cURL output captured in `response`, three `jq` reads put them in shell variables:

```bash
input_tokens=$(echo "$response" | jq -r '.usage.input_tokens')
output_tokens=$(echo "$response" | jq -r '.usage.output_tokens')
stop_reason=$(echo "$response" | jq -r '.stop_reason')

echo "$input_tokens,$output_tokens,$stop_reason" >> usage.csv
```

The two token counts live inside the `usage` object. The stop reason is a top-level field, and it is the value that tool-use loops read. Because `-r` strips the JSON quotes, `$stop_reason` holds a bare word such as `end_turn` that a shell comparison can match.